**Q: Right after an update, Claude Code contacted `raw.githubusercontent.com` at startup and I hadn't typed anything. Why? And will our non-interactive runs do that?**

That request is for the changelog feed behind the `/release-notes` command, which Claude Code fetches from `raw.githubusercontent.com`. Interactive sessions also fetch the feed in the background at startup when the cached changelog doesn't yet cover the version you're running. The first start after an update is such a case, which matches what you saw.

Your other runs won't make the request, because non-interactive sessions and cloud sessions never fetch the feed.